The dispatcher manages sandboxes in self-hosted Claude Managed Agents, and on Kubernetes its Deployment is `cma-dispatcher`. Stopping it is the first step before the database swap in a restore. Scale it to zero, wait for its running pods to go, and delete the sandbox pods:

```bash
kubectl -n cma scale deployment cma-dispatcher --replicas=0
kubectl -n cma wait --for=delete pod -l anthropic.com/role=dispatcher \
  --field-selector=status.phase=Running --timeout=2m
kubectl -n cma delete pod -l anthropic.com/role=sandbox
```

Repeat the commands for each environment, putting that environment's namespace after `-n`.